**Eight tools that can be overridden individually**

Eight tools in a Claude Managed Agents toolset can each receive their own settings through Terraform. Their block names are `write`, `web_search`, `web_fetch`, `read`, `grep`, `glob`, `edit` and `bash`. An override for any of them is added as an entry of the `configs` list, whose full path in the Anthropic provider's `anthropic_beta_agent` resource is `tools.agent_toolset_20260401.configs`.

```terraform
configs = [
  { edit = { enabled = true } },
  { glob = { enabled = false } },
]
```